**Artifacts in Claude Science: what they are and how to work with them**

Claude Science is now part of Claude. The standalone desktop app has closed, and users turn Claude Science on inside Claude; anyone who worked in the old app can bring that work over at claude.ai/move-claude-science.

When Claude analyzes your data with Claude Science, it sends its output into the chat as *artifacts*: figures, tables, and other files made from the analysis. If a file arrives in a format that doesn't suit you, ask Claude for the format you need.

An artifact can be questioned in place. Open a figure, table, or notebook file and click the part you want explained or changed; on a figure you can also drag across an area. Then write a comment. **Send** delivers the comment to Claude immediately, and **Queue** holds it so that several comments go together. On Team and Enterprise plans, commenting works only when the organization has **Artifacts** turned on.

Results also carry a record of their origin. Selecting **Details** on a figure, table, or other scientific result shows four things: the version, when it was made, the code behind it, and the packages that code used. What it says about files depends on where the result was made. Figures, tables, and protein structures made in the cloud list the data files behind them. Figures and tables made on your own computer or server list the files that their code names.

An artifact can also travel alone. Claude Science lets you share a single result without sharing the chat that produced it.